Ravi pushes a fix for a flaky test, waits for CI, then pastes the failure log into Claude Code. He has repeated this five times today and wants the result to arrive by itself.

A Claude Code channel can act as a webhook receiver. A channel is an MCP server that pushes events into a running session, so a webhook from CI, an error tracker, a deploy pipeline, or another external service arrives where Claude already has his files open and remembers what he was debugging.

The included plugins are Telegram, Discord, and iMessage; for a system without one, Ravi builds his own channel and tests it with `--dangerously-load-development-channels`. Webhooks arrive only while the session is open. Channels are a research preview, need claude.ai or Console API key authentication, exclude Amazon Bedrock, Google Cloud's Agent Platform, and Microsoft Foundry, and must be enabled on Team and Enterprise plans.